A Claude API request that leaves effort unspecified runs at `high` on Claude Opus 4.7 but at `medium` on Claude Opus 5.6, so changing from the legacy Opus model to the current one changes the level in use. Claude Fable 5.2 shares the `high` setting, while Claude Sonnet 5.6 and Claude Haiku 5.5 share `medium`. These values are each model's default for the effort parameter. Where a model has no such default listed, the parameter is unsupported on that model.